**Q: I administer a Claude apps gateway with a Bedrock guardrail. When it blocks a developer's prompt in Claude Code, is that text gone for good, or does it affect the rest of the session?**

It depends on the guardrail's `input_tagging` value, which sets where the gateway adds Amazon Bedrock input tags (Claude Code v2.1.316 or later on the gateway server).

With `last_message`, the gateway tags the `user` messages since Claude's last reply. After a block, the next prompt in Claude Code can pass, and Claude then receives the blocked prompt as part of the conversation.

With `user_messages`, `all_messages`, or `all_messages_and_system`, later prompts in the session can be blocked as well, until the developer removes the blocked prompt.